**I tried `thinking={"type": "off"}` from memory and I'm fairly sure I've got the word wrong. What does the Claude Messages API expect?**

`"off"` isn't one of the values. The Messages API has two values of `thinking.type` that turn thinking off: `"disabled"` and `"between_tools"`. Which one applies depends on the model, since each model accepts one of the two or neither. Claude Haiku 5.5 takes `"disabled"` and Claude Sonnet 5.5 takes `"between_tools"`, both at `high` effort or lower. Once either value is set, `type` is the only field allowed in the `thinking` object, so remove anything else you have in there. In the Python SDK, the argument for Claude Haiku 5.5 is:

```python
thinking={"type": "disabled"}
```